**`createServer()` in the MCP Apps example server**

`createServer()` is the function in the TypeScript MCP Apps example server (the app that displays the current server time) that constructs the `McpServer` with a `name` and `version`, registers the tool and the resource, and returns the server. It is passed to `createMcpHandler` and called once per request, so concurrent requests don't share a server.

```typescript
import { createMcpHandler, McpServer } from "@modelcontextprotocol/server";
import { toNodeHandler } from "@modelcontextprotocol/node";

function createServer() {
  const server = new McpServer({
    name: "My MCP App Server",
    version: "1.0.0",
  });
  // registerAppTool and registerAppResource calls go here
  return server;
}

const handler = toNodeHandler(createMcpHandler(createServer));
```